**`request_counts`**

`request_counts` is the field on a Message Batches API batch object that tallies the batch's requests by state. In the Claude Cookbook tutorial published October 8, 2024, using the Anthropic Python SDK's beta namespace, it holds five counters: `canceled`, `errored`, `expired`, `processing` and `succeeded`. The four-request example batch showed `processing=4, succeeded=0` on every poll while in progress. Once it ended, the counts were `processing=0, succeeded=4`.

```
# while in progress
RequestCounts(canceled=0, errored=0, expired=0, processing=4, succeeded=0)
# after the batch ended
RequestCounts(canceled=0, errored=0, expired=0, processing=0, succeeded=4)
```